**How to check AI Companion from an Android app with the Zoom Meeting SDK**

The partner-built Zoom plugin for Claude, kept in Anthropic's knowledge-work-plugins repository, documents `InMeetingAICompanionController` as the Zoom Meeting SDK's way to manage AI Companion features in an embedded meeting. With it, an app can check AI Companion's status and see which features are available. These steps follow the plugin's Java example.

**Step 1: Get the controller.** Import `us.zoom.sdk.*`, take the in-meeting service from the SDK instance, and ask that service for the controller.

```java
import us.zoom.sdk.*;

InMeetingService inMeetingService = ZoomSDK.getInstance().getInMeetingService();
InMeetingAICompanionController aiController = inMeetingService.getInMeetingAICompanionController();
```

**Step 2: Read the current state.** Three methods cover this. `isAICompanionEnabled()` reports whether AI Companion is enabled for this meeting, `getAvailableFeatures()` returns a `List<AICompanionFeature>`, and `isFeatureAvailable(...)` tests a single feature, here the automatically generated meeting summary.

```java
boolean isEnabled = aiController.isAICompanionEnabled();
List<AICompanionFeature> features = aiController.getAvailableFeatures();
boolean hasSummary = aiController.isFeatureAvailable(AICompanionFeature.SMART_SUMMARY);
```

**Step 3: Listen for changes.** The listener is registered on the in-meeting service from step 1. Pass an `InMeetingServiceListener` to `addListener(...)` and override two callbacks. `onAICompanionActiveChanged(boolean isActive)` delivers the new active state. `onAICompanionFeaturesChanged()` takes no arguments, and it is the place to call `getAvailableFeatures()` again.

```java
inMeetingService.addListener(new InMeetingServiceListener() {
    @Override
    public void onAICompanionActiveChanged(boolean isActive) {
        Log.d("AICompanion", "Active state changed: " + isActive);
    }

    @Override
    public void onAICompanionFeaturesChanged() {
        List<AICompanionFeature> features = aiController.getAvailableFeatures();
    }
});
```